**I pushed `managed-mcp.json` out yesterday. How can I tell Claude Code is honoring it?**

Go to a managed machine and run:

```bash
claude mcp list
```

When the file is in effect, the output contains only the MCP servers defined in `managed-mcp.json`, along with any you supply through the `managedMcpServers` managed setting.

Seeing a user's personal servers in that list means Claude Code isn't reading the file. Check two things: the file's path and the permissions on its parent directories. The expected locations are `/Library/Application Support/ClaudeCode/managed-mcp.json` on macOS, `/etc/claude-code/managed-mcp.json` on Linux and WSL, and `C:\Program Files\ClaudeCode\managed-mcp.json` on Windows.